**`error_type` on a managed authorization token exchange**

`error_type` gives a short classification of why a token exchange failed. It is an optional field of the `mcp_server_managed_auth_token_exchanged` activity in the Claude Compliance API feed (`GET /v1/compliance/activities`), which reports attempts to get an MCP server access token through enterprise managed authorization (auto-connect). The field applies when `outcome` is "failure". Its values include:

- "authorization_server_rejected"
- "authorization_server_unavailable"
- "identity_provider_rejected"
- "sso_session_invalid"
- "sso_connection_unsupported"
- "connector_scope_not_granted"
- "identity_assertion_refused"

The list is open. New values may be added over time, and an unrecognized one should be treated as a generic failure.